**Memory stores on Amazon Bedrock in the Anthropic Terraform provider**

The Anthropic Terraform provider (`anthropics/anthropic`) manages an Anthropic organization and its Claude Managed Agents resources as code. It is in public beta, and Anthropic notes that breaking changes may require updates to a configuration. One of its resources is `anthropic_beta_bedrock_memory_store`, which represents a `memory_store` on Amazon Bedrock. A memory store is a named container for agent memories, and it is attached to a session via `resources[]`.

A small configuration is enough to declare one:

```terraform
resource "anthropic_beta_bedrock_memory_store" "example_beta_bedrock_memory_store" {
  name        = "User Preferences"
  description = "Per-user preferences and project context."
}
```

The second quoted string on the first line is the resource's label within the configuration. Inside the block, `name` is the only required argument, and `description` is optional.

A name is a string of 1 to 255 characters and may not contain control characters. Names don't have to be unique, so two stores can both be called "User Preferences". The description is free text of up to 1,024 characters that says what the store contains.

Both strings have an audience beyond the person who maintains the Terraform files. The name and the description are each shown to the agent in sessions that attach the store. For that reason the description should be worded to be useful to the agent. In the example, "Per-user preferences and project context." tells the agent which kind of memories the store holds.